**So far my `content` has always been a plain string. How do I fit a picture and a question in there?**

Switch `content` to an array of blocks. The Claude Messages API accepts either a string or an array for `content`, and a vision request uses the array so that one `user` message holds both parts. Anthropic's Python and `ant` CLI examples put the `image` block first and follow it with a `text` block that asks the question:

```python
{
    "role": "user",
    "content": [
        {
            "type": "image",
            "source": {
                "type": "url",
                "url": "https://platform.claude.com/docs/images/vision-example.jpg",
            },
        },
        {"type": "text", "text": "What is in the above image?"},
    ],
}
```

The order is the same when the image's `source` is `base64`.